**Account binding of Claude Sonnet 5.5 thinking blocks**

Claude Sonnet 5.5's `thinking` blocks stay with the account that produced them, or with an account linked to it. If another account sends one, the API drops the block before the model sees it, and the request succeeds. Blocks from earlier models are not affected. Because this is a matter of routing between accounts and not a history edit, `prefix_mismatch_behavior`, the Claude API setting for edited conversations, has no effect on it.